**I was about to add an "optional" flag to one parameter of my PHP tool for Claude. Is that how it's done? It should also accept only two values.**

You don't need a flag. In a PHP `BetaRunnableTool` definition for the beta tool runner, a parameter is optional when its name is missing from the `required` list. To restrict the allowed values, give the property an `enum`. A `get_weather` tool shows both in its `input_schema`:

```php
'input_schema' => [
    'type' => 'object',
    'properties' => [
        'location' => [
            'type' => 'string',
            'description' => 'The city and state, e.g. San Francisco, CA',
        ],
        'unit' => ['type' => 'string', 'enum' => ['celsius', 'fahrenheit']],
    ],
    'required' => ['location'],
],
```

Only `location` is mandatory here. The `unit` parameter may be omitted, and its allowed values are `celsius` and `fahrenheit`.